**The Sprinto Plugin in the Claude Marketplace**

Sprinto is a plugin listed in the Claude marketplace at claude.com/marketplace/plugins/sprinto-mcp-plugins. According to its listing, it serves authorized users of an organization. It helps them inspect compliance status, search policies and evidence, and answer security questionnaires. It also helps them manage audits, controls, risks, vendors, people, policies, tasks and evidence, and the listing adds that it covers "much more."

The listing names the plugin's tools individually, and every name is built the same way. It begins with the prefix `action__`, which ends in two underscores, and continues with an action name in uppercase letters. Two short examples are `action__ADD_POLICY` and `action__ADD_VENDORS`.

The tools concerned with risk show the pattern across a single subject:

```
action__ADD_BULK_ORG_RISK_ITEMS
action__ADD_CUSTOM_ORG_RISK_ITEM
action__ADD_ORG_RISK_MITIGATING_NOTE
action__APPROVE_RISK_V2
```

Three of these four begin their action name with ADD. Going by the names, one concerns risk items in bulk, one concerns a single custom risk item, and one concerns a mitigating note. The fourth begins with APPROVE and ends in `_V2`.

A caution accompanies the tool list on the Sprinto page. It reads: "Only use plugins from developers you trust." The stated reason is that Anthropic has no control over which tools developers make available, and it cannot verify that those tools will work as intended or that they won't change.